**Blind spots of a `context.route` request hook**

Playwright's `context.route` lets a driver for the SDK browser toolset (beta, Anthropic's Python and TypeScript SDKs) inspect requests before the browser sends them. Three kinds of traffic pass without a hook like this seeing them: WebSocket handshakes, service-worker requests, and redirect hops. The remedies differ by kind. Service workers should be blocked. WebSocket handshakes and redirect hops should be checked with a hook that does see them.